# Worked example: hardening an overnight ticket-triage agent for self-hosted Claude Managed Agents 0.20.0

Suppose an agent sorts tickets while nobody is watching. It uses two MCP servers, `web_fetch`, and a custom tool, and its `multiagent` type is `multiagent_20261001`. A loader script sends it 120 events in one request. Here is what its owner changes for 0.20.0.

1. **Split the load.** The release limited a request to 50 events and answers bigger batches with `400`. The 120 events go out as three requests of 50, 50, and 20.

2. **Trim MCP tools.** With 0.20.0, each model request could carry up to 256 KiB more of MCP tool input schemas. That raises cost, and a request that overflows the context window ends the session. The owner enables only the tools that triage needs.

3. **Drop the unused MCP server properly.** For a session that already exists, the server and its toolset come out in the same update. Removing only the server returns `400`, and the agent keeps its access.

4. **Account for fetches.** Every `web_fetch` call gained an extra model request, which the inference provider bills.

5. **Add a session budget.** Turns that call sandbox or custom tools no longer stop at 500 model replies, and this agent's custom tool puts it in that group. Each unattended session gets a budget. The amount is in cents, so "500" means $5.

6. **Contain workflow runs.** Dynamic workflows are on by default, and an agent of this `multiagent` type can launch a run without a request to do so. A run can start as many as 1,000 agents. If workflows remain enabled, the owner limits what a run spends.